`traces.endpoint_url` on `anthropic_beta_telemetry_destination`, in the Anthropic Terraform provider, is the full URL of an OpenTelemetry collector's traces endpoint, for a collector that takes traces on a path other than `/v1/traces`. The API posts traces to it exactly as given and appends nothing. The rules for the destination's own `endpoint_url` apply, except that any path is allowed. It must have the same scheme, host and port as that URL, and is at most 2,048 characters.

```terraform
endpoint_url = "https://gateway.example.com"
traces       = { endpoint_url = "https://gateway.example.com/otlp" }
```